Reading the documents is the larger share of the cost when long subleases are summarized in bulk. For 1,000 agreements of 300,000 characters each, Anthropic puts input at $432 USD and output at $124 USD, or about $556 USD altogether. Those amounts assume 108,000 input tokens per agreement billed at $4.00 per million, and 6,200 output tokens per summary, thinking included, billed at $20.00 per million. The model behind these numbers is Claude Opus 5.5. Because summaries vary in length by document and from one run to the next, actual spending may not match.